# Reference card: where Claude Code 2.1.314 reports what happened

Four items in Claude Code 2.1.314 (October 30, 2026) help with diagnosis, each for a different person.

**Gateway operator: `guardrail_trace`.** This option was added to Bedrock upstreams on the Claude apps gateway. When an Amazon Bedrock guardrail filter fires on a request, it records which filter that was. The text that matched the filter is not written to the log, so use it to identify the filter and not to recover the triggering words.

**Administrator: Test connection.** For GitHub Enterprise, the Test connection action in admin settings was improved to try a further connection made the way cloud sessions connect. A failure of this second test produces a warning.

**Developer in auto mode: block messages.** When auto mode blocks a call, the improved message gives the command's name, explains that Claude may retry and that auto mode checks again, and points to `/permissions` as the place to review.

**API developer: Datadog tracing.** The `/claude-api` skill was updated so that its Datadog setup for API tracing sends the `dd-llmobs-enabled: true` header, matching the Console. A setup that the skill produced before this update is worth checking for that header. In the same update, the skill's instructions for installing `ant` lost the macOS `xattr` step, which had become outdated.

Of the four, `guardrail_trace` was the new option. The connection test, the block messages and the skill all existed and were revised in this release.